Stellar is assigned to 56-character addresses starting with `G`, XRP Ledger to 25–35-character addresses starting with `r`, and Bitcoin to addresses of 25–62 characters that begin with `bc1`, `1` or `3`. Tron covers 34-character base58 addresses with a leading `T`. Tezos accounts for `tz1`, `tz2` and `tz3`, while `KT1` is labelled Tezos (contract). These best-effort mappings are used to infer networks for unidentified TRES Finance addresses in the `tres-export-3rd-party-contacts` skill of the TRES Finance plugin for Claude Code.